**If I set `CLOUD_ML_REGION=eu` for Claude Code, do I also have to work out the multi-region hostname myself?**

Claude Code does that for you. It picks the correct hostname for Google Cloud's Agent Platform (formerly Vertex AI) according to the form of the `CLOUD_ML_REGION` value, whether that is `global`, a multi-region location such as `eu` or `us`, or a specific region such as `us-east5`.

For multi-region locations, the hosts it selects include `aiplatform.eu.rep.googleapis.com` and `aiplatform.us.rep.googleapis.com`. Host selection is separate from model availability, which varies across specific regions, multi-region locations, and global endpoints. You may still need a supported location or a supported model.